# Three credential types for Claude Managed Agents vaults, compared

In Claude Managed Agents, a vault holds credentials that an agent's sessions can use. It is created with `POST /v1/vaults` and a `display_name`, filled with `POST /v1/vaults/$VAULT_ID/credentials`, and put to use by passing `vault_ids` when a session or deployment is created. Secrets in a vault are write-only. The CMA API reference in Anthropic's launch-your-agent skill treats a vault as optional, for use only when a credential is in hand, and shows three `auth` types.

| `auth` type | Fields | Kind of secret |
|---|---|---|
| `static_bearer` | `mcp_server_url`, `token` | Bearer token for an MCP server |
| `mcp_oauth` | `mcp_server_url`, `access_token`, `expires_at`, `refresh` | OAuth access for an MCP server |
| `environment_variable` | `secret_name`, `secret_value`, `networking` | A named secret, such as an API key |

The bearer form looks like this:

```json
{"display_name":"Linear key","auth":{"type":"static_bearer","mcp_server_url":"https://mcp.linear.app/mcp","token":"..."}}
```

The two MCP types share a matching rule. Their `mcp_server_url` has to point at the same server as an entry in the agent's `mcp_servers[].url`. Both URLs are normalized before they are compared, so a difference in host case, a default port or a trailing slash is harmless. A different path, subdomain or non-default port breaks the match: a credential for `…/sse` does not match an agent configured with `…/mcp`.

The `environment_variable` type names no MCP server. Its `networking` field carries a setting instead, for example `limited` with an `allowed_hosts` list such as `["api.notion.com"]`.